**Q: I'm brand new to Zoom on React Native and I keep seeing different names pop up. Could someone lay out how the pieces stack, top to bottom?**

The Zoom plugin's architecture notes for the React Native Meeting SDK (in the anthropics/knowledge-work-plugins repository) list four layers:

1. **JS API layer:** the package `@zoom/meetingsdk-react-native`.
2. **Context/hook layer:** `ZoomSDKProvider` and `useZoom`.
3. **Native module layer:** `RNZoomSDK`, in Objective-C on iOS and Java on Android.
4. **Zoom native SDK layer:** MobileRTC on iOS and ZoomSDK on Android.

The first two names are the React-facing ones, and the last two layers are platform code. The notes describe the whole React Native package as a wrapper around the native Meeting SDKs in that fourth layer.